An outdoor-events planner has a small function that looks up conditions for a city. In the Claude Agent SDK, the developer exposed it to the agent with the Python `@tool` decorator (TypeScript uses `tool()`). She is moving to Claude Managed Agents (beta) and needs another way to tell the agent that this function exists.

Managed Agents handles this with a custom tool, declared in the agent's `tools` list. The entry has `type: "custom"`, a `name`, a `description` and an `input_schema` written in JSON Schema. In Python:

```python
agent = client.beta.agents.create(
    name="weather-agent",
    model="claude-opus-5-6",
    tools=[
        {
            "type": "custom",
            "name": "get_weather",
            "description": "Get the current weather for a city.",
            "input_schema": {
                "type": "object",
                "properties": {"city": {"type": "string"}},
                "required": ["city"],
            },
        }
    ],
)
```

The decorator's shorthand `{"city": str}` turns into the `properties` entry for a string named `city`. Her client then handles `agent.custom_tool_use` events and replies with `user.custom_tool_result`.